A conversation deep into many turns may be paying input charges for reasoning Claude did long ago. The Claude API offers a way to remove those earlier thinking blocks, with two trade-offs to weigh first: the removed reasoning is lost to Claude, and the prompt cache stops matching at the first block taken out. The control that does this is called thinking block clearing.